**Would bumping `claude-1.0` to a later 1.x release fix my config?**

*Inherited a service with `claude-1.0` hardcoded for the Claude API. My plan was the smallest possible change, like `claude-1.1` or `claude-1.2`.*

No 1.x release will work, because the whole Claude 1 family left together. On Anthropic-operated platforms, including the Claude API, `claude-1.0`, `claude-1.1`, `claude-1.2` and `claude-1.3` were all retired on November 6, 2024. Retired models are unavailable, and the Messages API answers a request for one with a 404 `not_found_error`. Anthropic recommends the same replacement for all four IDs: `claude-haiku-4-5-20251001`. Put that in your config and test the service thoroughly against it to see how it performs on your tasks. Partner-operated platforms such as Amazon Bedrock keep their own retirement schedules.